claude.ai in your browser is where to go when Claude says that a Claude Science chat can't use your own compute, meaning a server, lab machine, or cluster that you connected. Start a new chat there. Claude Science is in beta and is available on paid Claude plans.